On call, thread to PR (turning a Slack thread into a pull request), company brain, self-serve data and routine reporting are the five use cases against which eight startups were compared. The group was made up of Descript, Valence, Orderful, Moritz, Flagler Health, Campfire, NavigateAI and Kikoff. Not all of them spread Claude across nearly every Slack channel; others concentrated on just one or two uses. The comparison appears in Anthropic's Claude Tag guide for startups, dated November 13, 2026.